**Branching on a server's JSON-RPC or OAuth error in the MCP Inspector CLI**

A script that must react to the exact error a server returned does not have to parse the `message` text of the MCP Inspector CLI's stderr envelope. If the MCP server answered with a JSON-RPC error, the `server_error` envelope exposes that error's code as `jsonRpcCode`; the related `jsonRpcData` is present only if the server sent data. If the authorization server rejected the OAuth flow, the `oauth_error` envelope exposes its answer as `oauthError` and `oauthErrorDescription`.